`GET /v1/models` is the endpoint where an LLM gateway lists its models. On a gateway that uses `gateway_api_format: anthropic`, Claude for Outlook needs the ID of a supported model (Claude Opus 4.7 or later, or Claude Sonnet 5 or later) in that endpoint's response for users' tokens. The `available_models` key in the organization's manifest or bootstrap response doesn't substitute for it: an ID that appears only there isn't added to Outlook's model menu.